A data analyst, Marcus, was told that IT now routes Claude Code through the company's startup script, with an extra profile option. He wants to confirm that his laptop picked up the change and read the option correctly.

Claude Code shows the launch command it resolved from the `CLAUDE_CODE_PROCESS_WRAPPER` variable or the `processWrapper` setting, the two ways to name a corporate launcher. Inside a session, Marcus runs `/status` and reads the Self-exec entry, which also warns when the running background service doesn't match that command. From the shell he can get the same information with:

```
claude daemon status
```

The shell command keeps reporting after the variable is unset, when `/status` no longer shows the entry.

The check matters because versions before v2.1.208 ignore the variable, and versions before v2.1.210 ignore the setting without reporting an error. Windows machines ignore the variable and run unwrapped.